When users of a tool built on Claude Opus 5.5 wait too long for text to arrive, one option is to keep the model and pay more for speed. Claude Platform offers faster output from Claude Opus 5.5 (`claude-opus-5-5` on the Claude API) in exchange for premium pricing. The feature that makes this trade of cost for speed is called fast mode.